**Telling a thinking-mismatch 400 from any other 400**

A 400 can have many causes, so a control request is needed: if the untouched history draws the same 400, the edit was not the reason. To learn whether a Claude model rejects stale reasoning, take a conversation that this very model generated, change something ahead of a `thinking` block, and send it with the beta header `thinking-binding-controls-2026-08-01` but without the `prefix_mismatch_behavior` field. Getting an empty array back settles nothing either way. This paired test is the probe for preserved-thinking enforcement.